**Q: I maintain an MCP SDK with both client and server halves. What does the HTTP header proposal expect each half to offer?**

MCP SEP-2243 (created 2026-02-04), which standardizes HTTP headers for the Streamable HTTP transport, gives each half its own implementation requirement. Server SDKs must provide a mechanism, such as an attribute or a decorator, that lets developers mark tool parameters with `x-mcp-header`, the schema marker that causes a parameter to be mirrored into a header like `Mcp-Param-Region`. Client SDKs must implement the behavior of extracting the header values and encoding them, for example wrapping a non-ASCII string in `=?base64?...?=`. The SEP is a historical record, so confirm the details against the current MCP specification.